**Management saw my Streamlit demo of a Claude support assistant and wants it live for customers next week. Can the demo go out as is?**

It needs another piece first: deploying Claude as a real-time support chatbot requires an API service.

Streamlit is a Python framework, and calling your Python chatbot functions from a Streamlit chat interface is a reasonable way to test the code. That setup is an example environment, though, and not the deployment design.

To move forward, develop a simple API wrapper that turns your code into an HTTP service, using Flask or FastAPI for example. Then build a user-friendly web interface through which customers interact with the Claude-powered agent. Plan the launch around those two pieces of work, and treat the Streamlit app as the place where you tried out the chatbot.